**Three pass criteria for a PDF task, and where they are recorded**

Reading the PDF with an appropriate library or command-line tool, extracting every page, and saving the text to output.txt are the criteria in Anthropic's sample evaluation for an Agent Skill. They form a simple rubric stored as a list of strings under `expected_behavior`. The other three fields of the JSON identify the Skill, the task and the input files:

```json
"skills": ["pdf-processing"],
"query": "Extract all text from this PDF file and save it to output.txt",
"files": ["test-files/document.pdf"]
```

No built-in mechanism currently executes evaluations written this way.